Snow reports for a ski resort's website are drafted each morning by a small Rust program that calls Claude. The developer's earlier HTTP clients all needed a backoff helper, so the to-do list has an item for adding one here too.

That item can be crossed off. The Claude API Rust SDK (the `anthropic` crate, in beta) retries failed requests itself, so a single awaited call is enough:

```rust
use anthropic::Client;
use anthropic::types::messages::{MessageCreateParams, MessageParam};

let client = Client::from_env()?;
let params = MessageCreateParams::new(
    "claude-opus-5-6",
    [MessageParam::user("Write today's snow report.")],
    16000,
);
let message = client.messages().create(&params).await?;
```

The program still has to decide what to do with an error that the call returns. That decision should rest on the `CallError` variant and, for an API error, on `kind()`, and never on the wording of the message.